An onboarding specialist keeps a hand-edited spreadsheet of which new hires were asked to join the company's Claude organization and who responded. It drifts out of date whenever someone else sends a reminder.

A script against Anthropic's Compliance API can rebuild that history, because `GET /v1/compliance/activities` logs each stage of a user invite: `org_user_invite_sent`, `org_user_invite_re_sent`, `org_user_invite_accepted`, `org_user_invite_rejected` and `org_user_invite_deleted`. Two further types concern the organization-wide switch rather than a single invite. `org_member_invites_enabled` and `org_member_invites_disabled` record an admin turning member invites on or off for the organization. The script lists whichever types it needs under `activity_types[]`; this request covers sends and reminders:

```http
GET /v1/compliance/activities?activity_types[]=org_user_invite_sent&activity_types[]=org_user_invite_re_sent
```

Results are paginated, so the script should fetch pages until `has_more` turns `false`.